No central refresh or revocation, a flow each user must repeat, and failure in headless or remote environments are the three weaknesses of running OAuth on a local stdio MCP server. The approach is possible, using a browser, a redirect caught on a localhost port and the OS keychain for the token. Still, the auth reference in Anthropic's mcp-server-dev plugin pushes OAuth projects strongly toward remote HTTP. Developers who have no choice are told to package the server as MCPB so that at least the runtime is predictable, and that a localhost-redirect helper comes with `@modelcontextprotocol/sdk`.